Updates that change a Claude Managed Agents agent add versions, so a developer may want to see the whole history with dates. In Ruby, every entry in that history offers its `version` along with `updated_at`, a timestamp that responds to `.iso8601`. Iterating over all of them takes `auto_paging_each` on the result of the beta method `client.beta.agents.versions.list(agent.id)`.

```ruby
client.beta.agents.versions.list(agent.id).auto_paging_each do |item|
  puts item.version
  puts item.updated_at.iso8601
end
```